**Choosing the non-fullscreen renderer in Claude Code**

Claude Code has a renderer that is not fullscreen, and it is reached through the `/tui` command. Users who type `/tui default` for it can keep doing so, as that form continues to work. From version 2.1.327 onward, the renderer also has a new name, `classic`, typed like this:

```
/tui classic
```